**Q: A colleague filed a spend limit increase request last month and then left our organization. Now I can't find it in the Claude API listing. Did my filter break something?**

Probably not. The beta List Spend Limit Increase Requests endpoint, `GET /v1/organizations/spend_limit_increase_requests`, excludes requests whose requester is no longer a member of the organization. Your former colleague's request is left out of the results for that reason, even when you send no filters at all. Omitting `status[]` returns requests of all statuses, but the membership exclusion still applies. Keep this in mind when you count requests from this endpoint, since the total covers only people who are still members.